A first-time founder is deciding how much customer research to do before writing any code, and looks for a case where interviews shaped the product. Kepler's founders offer one. Vinoo Ganesh and John McRaven spent years at Palantir building data systems for defense, energy and financial firms, work that shaped how they think about trust where answers must be verifiable. Before founding Kepler they spoke with 147 financial firms, including private equity, hedge funds and investment banks. Nearly all of them said the same thing: everyone wanted to use AI for research, but nobody trusted the output. One managing director asked, "How am I supposed to trust something I can't audit?" According to Anthropic's April 30, 2026 profile, their answer was deterministic infrastructure serving as a trust and verification layer for AI.